**Can I write one AI diligence statement and paste it into every project?**

Reuse the structure, but write the content fresh each time. An AI diligence statement discloses AI's role in a piece of work and your responsibility for the output, so it has to describe what happened on that particular project. The right approach is a template with project-specific details filled in:

- what AI did
- what you reviewed
- what you changed

A consistent format across projects is fine. A generic statement that is copied and pasted without describing your actual process provides very little value.